Amazon Bedrock, Amazon Bedrock (bedrock-runtime) and Claude Models on Google Cloud (Google managed) share one beta header rule for fallback credit. A request there needs either `fallback-credit-2026-07-01` or `fallback-credit-2026-06-01`. Neither `server-side-fallback-2026-07-01` nor `server-side-fallback-2026-06-01` is among the options on these three platforms, although the Claude API accepts both. Fallback credit is in beta on the Messages API, and it cuts the cost of sending a refused request to a second model.